`user.tool_confirmation`, `user.tool_result` and `user.custom_tool_result` are events that respond to an agent turn. Claude Managed Agents (beta) does not accept them in a session's `initial_events`, the array sent at session creation, because no agent turn exists yet. `user.interrupt` is excluded as well, since there is no turn to stop. `system.message` is also not accepted for a session, which differs from `initial_events` on a scheduled deployment. Only `user.message` and `user.define_outcome` are supported.